**Incident review: effort changes rejected after a Claude Opus 5 service changed AWS routes**

*Summary.* A document-drafting service built on Claude Opus 5 began returning 400 errors after its traffic moved from Claude Platform on AWS to Amazon Bedrock. The failing requests all used per-message effort, a beta Messages API feature in which a `role: "system"` message with empty `content` and a new `output_config.effort` value changes the effort level for later turns while the cached prefix still matches.

*What we saw.* Amazon Bedrock answered with `Extra inputs are not permitted`, the error it gives Claude Opus 5 for a per-message effort change.

*Root cause.* We assumed that a feature working on one AWS route works on the others. Each platform that offers per-message effort does so in beta, through the Messages API, for select models only. On AWS there are three separate lists: Amazon Bedrock, Amazon Bedrock (`bedrock-runtime`) and Claude Platform on AWS.

Our old route, Claude Platform on AWS, covers eight models: Claude Fable 5.2, Fable 5.1, Opus 5.6, Opus 5.5, Opus 5, Sonnet 5.6, Sonnet 5.5 and Haiku 5.5. No other AWS route lists Claude Opus 5, Claude Sonnet 5.5 or Claude Haiku 5.5. Our new route, Amazon Bedrock, has the shortest list of any platform: Claude Fable 5.1, Claude Mythos 5.1 and Claude Opus 5.5, with no Sonnet or Haiku model.

*Resolution.* Traffic went back to Claude Platform on AWS.

*Follow-up actions.*

1. Before any routing change, check the model against the list for the exact destination platform and hosting option.
2. If the service must run on all three AWS routes, evaluate Claude Fable 5.1 and Claude Opus 5.5, the only two models that the three lists share.